`allowedHosts` in Java and PHP, `AllowedHosts` in C# and Go, and `allowed_hosts` elsewhere all name one networking setting of a `limited` Claude Managed Agents (beta) environment. It opens each host you list to code in the sandbox for any request, with Go's module services as the exception. Keep it to the hosts the agent needs, and count among those the host of every MCP server that you operate or trust.